**Checking a model against the refusal guidance, family by family**

An application that runs on `claude-haiku-5-5` and gets a declined request is using the one Haiku model on the list. Sonnet has two entries, `claude-sonnet-5-5` and `claude-sonnet-5-6`. Opus has three: `claude-opus-5`, `claude-opus-5-5`, and `claude-opus-5-6`. Fable contributes `claude-fable-5`, `claude-fable-5-1`, and `claude-fable-5-2`, and Mythos adds `claude-mythos-5`, `claude-mythos-5-1`, and `claude-mythos-5-2`. Together these twelve are the supported models for Claude's refusals and fallback troubleshooting.